Rippit, a Claude marketplace plugin for large datasets, carries out bulk analysis on its own platform rather than in Claude's context window, the space holding what Claude reads during a conversation. Claude describes the task a single time, and Rippit then applies that task to every record. Rippit's listing says this arrangement keeps large jobs fast and affordable.